A developer who maintains a large monorepo wants Claude's CI runs to follow a configuration that she keeps in one JSON file, and she was about to write a shell step to put it in place. The Claude Code GitHub Action has an optional `settings` input for this. It takes Claude Code settings in either of two forms: a JSON string written directly in the workflow, or a path to a settings JSON file.

Since her configuration already exists as a file, she passes its path:

```yaml
- uses: anthropics/claude-code-action@v1
  with:
    anthropic_api_key: ${{ secrets.ANTHROPIC_API_KEY }}
    settings: "/path/to/settings.json"
```

One use of the input is pre-approving built-in tools, which is done by adding a `permissions.allow` rule to the settings. CLI arguments such as `--max-turns` go in the separate `claude_args` input.